**Q: From what I remember, a retiring Claude Code runner lets go of a busy session the instant the turn ends. Still true?**

That was the behavior before v2.1.280. It concerns runners in Claude Code self-hosted environments (public beta on Team and Enterprise plans, off by default) that have reached their `--retire-at` time, the scheduled point at which a runner stops taking work and releases its sessions.

From v2.1.280, a session that is mid-turn is still released after the turn finishes, but the runner first waits for the session's process to report the turn's end to Anthropic. The wait is bounded: it lasts no longer than `SELF_HOSTED_RUNNER_POST_TURN_SETTLE_MS`.